Players in a text-adventure game each hold a long back-and-forth with a narrator powered by Claude. The PHP server has installed the SDK's `RefusalFallbackMiddleware`, which retries refused `->beta->messages` calls on a fallback model for providers without server-side support. What remains unclear is what the individual turns must carry.

Each conversation gets one `BetaFallbackState`. The server creates it when a playthrough begins and passes it on that playthrough's requests under the `fallbackState` key of `requestOptions`. A different player's story gets a separate object. The state class and the middleware both live in the `Anthropic\Lib\Middleware` namespace.

```php
use Anthropic\Lib\Middleware\BetaFallbackState;
use Anthropic\Lib\Middleware\RefusalFallbackMiddleware;

$state = new BetaFallbackState(); // one per conversation

$message = $client->beta->messages->create(
    model: $providerModelId,
    maxTokens: 16000,
    messages: $history,
    requestOptions: ['fallbackState' => $state],
);
```